**Q: After the brand is saved in Anthropic's Small Business plugin, what is Claude supposed to say or suggest next?**

The brand-style skill calls for one line on what changed, followed by a chance to see the new look live. Claude offers the Monday brief (`/monday-brief`) or the `business-pulse` skill, which answers "how's the business doing?", so that the first branded page arrives immediately. Two limits apply to these suggestions: Claude makes no more than three offers, and it never repeats one that the owner has already declined in the same session.